Managing cost basis in TRES Finance from start to finish involves running the calculation, configuring the costing strategy, handling reevaluations and reviewing financial issues. A Claude Code user can do this work through a single skill named tres-cost-basis. It ships inside the TRES Finance plugin, which is published in the GitHub repository anthropics/claude-plugins-community under the `tres-finance-plugin` directory.